# Troubleshooting: something seems to be missing from `GET /v1/compliance/activities`

These entries cover expected behavior of the Claude API's compliance activity feed that can look like lost data.

**The export stops early.** Check the loop's exit condition. A page may contain fewer than `limit` activities even though `has_more` is `true`. Stop only when `has_more` is `false`.

**A parent key filtered to one organization shows no copied activities.** Some activities apply to several organizations and are recorded as a copy for each. A key for the parent organization never returns those copies, and adding `organization_ids[]` does not change that. To read an organization's copies, use a key restricted to that organization.

**No new `age_verified` activities arrive.** The type is retired, and the feed no longer records age verifications. Activities of this type that were recorded earlier are still returned.

**A `billing_detail_updated` activity has no value in it.** The activity reports that one of the organization's billing details changed: a value was set or removed, or a change Anthropic proposed was accepted or declined. The value itself is not included. Changes to billing email recipients appear separately as `billing_emails_updated`.

**Claude Code agent proxy token events are fewer than the requests.** `ccr_agent_proxy_anthropic_oidc_token_minted` is recorded once per fresh short-lived identity token for an anthropic_oidc credential, and a request served from the token cache records nothing. `ccr_agent_proxy_anthropic_oidc_token_exchanged` is recorded once per call that exchanges such a token for short-lived credentials in the organization's own cloud, and requests served from the exchanged-credential cache are likewise unrecorded. It exists only for exchange targets such as "aws" and "gcp", because the "direct" target has no exchange step. Per-request detail is in the agent proxy network events.